MAD stands for Median Absolute Deviation: the median of the absolute differences between each value of a metric X and the median of X. The scverse quality control guidelines in the single-cell-rna-qc skill of Anthropic's bio-research plugin define it, and the outlier bounds built from it, as follows:

```
MAD = median(|X - median(X)|)
Outlier bounds = median ± n_MADs × MAD
```

Here `n_MADs` is the number of MADs that the bounds lie above and below the median.